**From 90 days of sales to a 30-day brief: the time windows**

The content-strategy skill in Anthropic's Small Business plugin looks backward at sales and forward at promotion, and each stage has its own time frame.

**Looking back 90 days.** Claude pulls sales from an authenticated connector, which may be QuickBooks, PayPal or Square according to the user's choice. The default range is the last 90 days. A business with a shorter record has its full history used. Four fields are extracted: product or service name, date sold, revenue and quantity.

**Placing the business in its season.** Claude next weights its recommendations against any seasonal patterns that the owner has described. Where a category lacks strong data from the user, industry benchmarks fill in, for example "Q1 is strong for tax services."

**Looking ahead 30 days.** Based on those seasonal patterns, Claude flags the products that should ramp up or ramp down during the next 30 days.

**Writing the brief.** The result opens with an executive summary of 1–2 sentences, for which the skill offers this pattern: "Your best sellers are X and Y. Seasonal shift to Z is starting." The section called Push hard follows, listing the top 2–3 products along with a recommended content angle, such as "Case study on ROI" or "How-to video". Four more sections complete the six: Hold steady, Reposition or pause, Seasonal opportunities and Recommended offers. The skill's example length for the whole brief is 200–400 words, intended to be short and actionable rather than an essay.